To let a Claude Managed Agents (beta) agent authenticate to an OAuth-protected MCP server such as Notion's, store the tokens in a vault with a body like this:

```json
{
  "display_name": "Notion (workspace-foo)",
  "auth": {
    "type": "mcp_oauth",
    "mcp_server_url": "https://mcp.notion.com/mcp",
    "access_token": "<current access token>",
    "expires_at": "2026-04-02T14:00:00Z",
    "refresh": {
      "refresh_token": "<refresh token>",
      "client_id": "<your OAuth client_id>",
      "token_endpoint": "https://api.notion.com/v1/oauth/token",
      "token_endpoint_auth": { "type": "none" }
    }
  }
}
```

Note the nesting: `access_token` and `expires_at` sit directly under `auth`, while `refresh_token`, `client_id`, `token_endpoint` and `token_endpoint_auth` go inside `refresh`. This shape is the MCP OAuth credential, identified by `"type": "mcp_oauth"`.